**`Number.isInteger` versus `Number.isSafeInteger` for large integers**

`Number.isInteger` dispatch in Translation A, the rulebook-guided TypeScript port of toml 0.10.2, matched Python for `2**53`, while the `Number.isSafeInteger` gate in Translation B, the scratch port, did not:

```
A: 9007199254740992
B: 9007199254740992.0
```

B thereby converted a TOML integer to a TOML float without warning. The run1-toml difference report in Anthropic's `code-migration-kit-with-claude-code` repository ruled "rulebook right" on integers beyond 2^53, pointing to the row in rulebook section S2 under which integers beyond MAX_SAFE_INTEGER get a TODO marker and are translated as number. It called B's added `bigint` support harmless scope creep.